**`initial_events.user_message.content.text`**

`initial_events.user_message.content.text` is the text content block of an initial user message in the `anthropic_beta_deployment` data source of the Anthropic Terraform provider. A deployment is a configured instance of an agent, and its initial events are sent to each session immediately after the session is created. The block has a single attribute, a read-only String also named `text`, which holds the text content.

```text
initial_events.user_message.content.text
  text  (String, read-only)
```